Conversation management is one of four task groups in Anthropic's car insurance example of a Claude customer support chatbot. It has two parts: staying on the topic of car insurance and redirecting off-topic questions to relevant subjects. When a customer raises something unrelated to insurance or cars, the intended behavior is for Claude to clarify that it does not discuss unrelated topics and then steer the user back to car insurance.